Claude's Microsoft 365 connector, used with a work or school account, operates as a secure proxy. Original documents, emails and files remain in the organization's Microsoft 365 tenant. The connector fetches data on demand during active queries and doesn't cache file content. One exception applies: for some files and email attachments, Claude can request the original through the connector and save a copy outside Microsoft 365, either in the cloud environment or on the computer where Claude is running. That capability is rolling out gradually and isn't available to every organization.